The six `cache_miss_reason.type` values of Claude API cache diagnostics split four and two.

| Type | Points to |
| --- | --- |
| `model_changed` | `model` |
| `system_changed` | `system` |
| `tools_changed` | `tools` |
| `messages_changed` | `messages` |
| `previous_message_not_found` | no comparison produced |
| `unavailable` | no comparison produced |

Each of the first four identifies the part of the request that diverged from the previous request and includes the integer `cache_missed_input_tokens`. The last two locate nothing, because in those cases no comparison result was produced.